**AWS SigV4 signing for Message Batches on Claude Platform on AWS**

AWS SigV4 is the request signing that the curl example uses to create a Message Batch on Claude Platform on AWS. It takes the place of an Anthropic API key. The `--aws-sigv4` option names the region and the `aws-external-anthropic` service, `--user` supplies the access key ID and secret access key, and the session token goes in the `x-amz-security-token` header:

```bash
--aws-sigv4 "aws:amz:$AWS_REGION:aws-external-anthropic" \
--user "$AWS_ACCESS_KEY_ID:$AWS_SECRET_ACCESS_KEY" \
-H "x-amz-security-token: $AWS_SESSION_TOKEN"
```

These lines belong in a request to `https://aws-external-anthropic.$AWS_REGION.api.aws/v1/messages/batches`.